The terminal login feature of single sign-on gives every developer a way to use the `ant` CLI against a self-hosted Claude Managed Agents server under their own identity, taken from the organization's OpenID Connect (OIDC) identity provider. Its four steps divide evenly. The administrator registers an application in the identity provider, then adds it to the issuer entry, the provider's block under `auth.issuers` in the settings file. Each developer logs in with `cma-server-admin login`, then points `ant` at the server by setting `ANTHROPIC_BASE_URL`.